# Worked example: tracing a failed token refresh on Google Cloud

A developer runs Claude Managed Agents on Google Cloud (Anthropic managed) and suspects that an MCP OAuth credential in a vault has stopped working. She calls the beta validation endpoint, authenticating with a `gcloud` access token:

```bash
curl https://claude.googleapis.com/v1/projects/$ANTHROPIC_GOOGLE_CLOUD_PROJECT/locations/global/workspaces/$ANTHROPIC_GOOGLE_CLOUD_WORKSPACE_ID/invoke/v1/vaults/$VAULT_ID/credentials/$CREDENTIAL_ID/mcp_oauth_validate \
    -X POST \
    -H 'Content-Length: 0' \
    -H 'anthropic-version: 2026-10-21' \
    -H 'anthropic-beta: managed-agents-2026-04-01' \
    -H "Authorization: Bearer $(gcloud auth application-default print-access-token)"
```

In the reply she finds that `refresh` is an object. That field covers the refresh-token exchange attempted on a 401, and it would be null had no refresh been attempted.

Next she reads `refresh.status`, which is `"failed"`: the token endpoint, the service that issues access tokens, answered with an error. The three other possible values would have led her elsewhere. With `"succeeded"`, a new access token was returned. With `"connect_error"`, a DNS, TLS or connection error blocked the way to the token endpoint. With `"no_refresh_token"`, the credential had no refresh token stored and no exchange was attempted.

Only the `failed` status populates `refresh.http_response`, so she has the token endpoint's captured error to inspect. It is a `BetaManagedAgentsRefreshHTTPResponse`. She notes the `status_code`, sees from `content_type` which `Content-Type` header the endpoint sent, and opens `body` for the error text. Two limits apply to that text. Sensitive values have been scrubbed from it, and it may be truncated. She checks `body_truncated`, finds `false`, and knows that nothing was cut off before she copies the error into her bug report.